**Can I point a Claude telemetry destination at our internal collector's IP address? And where do I add one?**

An IP address or internal host won't work. The Claude API delivers its OpenTelemetry spans (beta) only to public HTTPS hosts, so that a destination can't target internal infrastructure. The OTLP endpoint URL must be the HTTPS base URL of your backend's OTLP/HTTP endpoint, on port 443, using a hostname rather than an IP, with no redirects. Leave `/v1/traces` off the end.

To add one, an organization admin opens Settings > Telemetry destinations in the Console, chooses Add destination, and picks a provider or Custom. Members who aren't organization admins can't do this.